**Q: What does Anthropic think makes someone a Claude Code power user, and does its advanced workshop teach that?**

Anthropic names two things that separate casual Claude Code users from power users, and its "Claude Code: Advanced" workshop goes deep on both. The first is engineering the context that Claude works with. The second is agent orchestration, which Anthropic frames as multiplying yourself. Under orchestration it lists subagents, parallel sessions, and agents that complete long-running work without supervision, in Anthropic's words "while you're in a meeting." The 90-minute session is organized around these two skills.